Finding Claude Messages API calls by the betas that they named, their token limit, or their output format is possible from OpenTelemetry data on the `anthropic.messages.create` span. The names sent in the `anthropic-beta` header are listed in a string array called `anthropic.beta`. The `max_tokens` value is recorded as the integer `gen_ai.request.max_tokens`. A request for JSON output is marked by the value `json` in `gen_ai.output.type`, an attribute that the Claude API and the Anthropic SDK leave off for all other requests.